**Q: A colleague mentioned that our web app will need some extra token to join Zoom meetings hosted by other companies' accounts. Is that right?**

A: Yes, according to the zoom-meeting-sdk-web skill, which is part of the partner-built Zoom plugin in Anthropic's knowledge-work-plugins repository. It carries a notice marked "IMPORTANT (March 2026)" saying that apps joining meetings outside their account will require an App Privilege Token (OBF) or a ZAK token. The condition is that the meeting sits outside the app's own account.

In Client View, the full-page option of the Zoom Meeting SDK for Web, `ZoomMtg.join()` has a parameter for each: `obfToken` takes the App Privilege Token and `zak` takes the host's ZAK token. The skill also lists missing OBF/ZAK requirements for meetings outside the app account among its common failure points.